Blender and Claude have to run on one machine for Claude to work with an open scene. Claude Desktop satisfies that condition, while claude.ai in a browser does not. Anyone choosing between the two for Blender work should therefore pick Claude Desktop, because the same-machine requirement is a condition of the Blender connector.